A help-desk technician at a school district is puzzled. A teacher says she turned on the lesson-planning plugin in Claude and uses it on her laptop, yet his export of plugin downloads has no entry for her.

His export is reading only `claude_plugin_downloaded` from the Claude Compliance API activity feed, and that activity deliberately skips some fetches. A plugin the member enabled in Claude appears on the feed as `claude_plugin_enabled`, and its later delivery by a client's background sync is not recorded again. Re-syncs are not recorded either, nor are fetches that only display the plugin's files in the browser. To see her, he asks for both types:

```
GET /v1/compliance/activities?activity_types[]=claude_plugin_downloaded&activity_types[]=claude_plugin_enabled
```

A page can hold fewer than `limit` activities while `has_more` is `true`, so his export keeps paging until `has_more` is `false`.